Editing, polishing, managing and publishing videos through a conversation is possible for people who keep their recordings in Tella, a tool for recording and sharing video. They describe what they want in plain language, and Claude works on videos from their entire Tella library. The integration that brings that library into Claude is the Tella connector, which appears in the Claude marketplace.